A product lead is comparing AI models for a tool that writes long legal documents. Every candidate produces a convincing sample paragraph, so the demos tell him little. EvenUp, which builds AI for personal injury law firms, faced this choice and selected Claude, with Claude Opus 4.8 handling the deepest reasoning. According to Anthropic's case study, the decision came down to two capabilities: consistency and long-context performance, meaning how well a model works across very long material. Emre Yamangil, EvenUp's Principal Machine Learning Engineer, said other models can write one good paragraph, and added: "Keeping a single consistent story across thirty pages is the real test." The product lead could apply the same test by judging each model on a full-length document instead of a short sample.